# How Claude Discovers the Authorization Server of a Remote MCP Server

A remote MCP server that uses OAuth has to tell Claude where users sign in. The same authentication infrastructure backs claude.ai, Claude Desktop, Claude mobile, Claude Code and Cowork, so one discovery sequence covers all of them.

The sequence centers on the protected resource metadata document, a JSON document defined by RFC 9728. Claude reads it to learn which authorization server issues tokens for the MCP server. That authorization server can be on a different host from the MCP server.

Discovery begins with a refusal. The MCP server answers an unauthenticated request with a `401` whose `WWW-Authenticate` header points at the metadata document:

```http
HTTP/1.1 401 Unauthorized
WWW-Authenticate: Bearer resource_metadata="https://mcp.example.com/.well-known/oauth-protected-resource"
```

The status code is part of the requirement. Claude doesn't honor a `WWW-Authenticate` header on a `200` response, so a server that attaches the header to a successful reply never starts sign-in.

Inside the document, the `resource` field identifies the protected server. Its value must exactly equal the MCP server URL as the user enters it in Claude, path component included. When users enter `https://mcp.example.com/mcp`, a `resource` of `https://mcp.example.com` doesn't meet the rule.

The last link belongs to the authorization server, which must publish discovery metadata of its own at its `/.well-known/` paths. Either of two formats works: RFC 8414 authorization server metadata or OpenID Connect Discovery 1.0. Publishing the metadata isn't sufficient by itself, because the host must also be reachable from Anthropic's published egress range, the IP range that Claude's requests come from.